**Can I move my `coordinator` agent over gradually, say the type today and the subagents in a second call? And do the agent entries need rewriting?**

Do it in a single update. Moving a Claude Managed Agents (beta) agent to `multiagent_20261001` means sending one complete `multiagent` block:

1. Put `"multiagent_20261001"` in `type`.
2. Place the agents it may call in `subagents.predefined_agents`. Each entry keeps its current form, so no rewriting is needed.
3. If it consults an advisor model, set `advisor` to `{"type": "enabled", "model": "..."}` with that model.

Splitting the move has a cost: the first update replaces the block, so the subagent list would be emptied and the advisor disabled by default. Amazon Bedrock doesn't support the new type.